When a recipe-scaling agent fails, the app's alert tells the on-call engineer only which run was affected. She then scrolls through a long history looking for the moment of failure, and teammates describe locations to each other as "about two thirds down."

Claude Managed Agents supports a deep link that removes the hunt. Appending this query string to a session's URL in the Console points to one specific event:

```
?event={event_id}
```

Here `{event_id}` stands for the event's `id`, a field that every persisted session event carries. The app's error handler can take the `id` of the relevant event, add it to the session's Console URL, and put the finished link in the error report. The link leads into the Console session viewer, which only Developers and Admins can use.